`inferenceBedrockAwsDir` sets the folder with AWS config/credentials for Claude Desktop on 3P, and Code sessions over SSH follow it. On the remote host, they read the AWS files from the same folder under the user's home folder there. This works only when the configured folder is inside the home folder on the computer running Claude Desktop. If it lies outside the home folder, the SSH sessions need a launcher.